**Q: Total beginner here. The `data/` folder in my new agent-sdk-workshop breakout is empty. What goes in it, and how do I know what format to use?**

It holds your mock data as JSON files. In Anthropic's agent-sdk-workshop repository, each breakout (an agent for one use case) gets an empty `data/` directory from the template, and you drop in JSON files that match the tool categories your agent will use. Those categories are the ones you list under `TOOL_CATEGORIES` in the breakout's `config.py`:

```python
TOOL_CATEGORIES = [
    "knowledge",  # pick from COMPONENTS.md
]
```

For the format, open `02-breakouts/freeform/data/README.md`, which describes the data shapes. To work out the content, think about what a human doing the agent's job would have open on their screen.